**Q: My understanding is that a control account and its subledger ought to agree exactly when postings happen in real time. Does the finance plugin's reconciliation skill agree, and what steps does it follow?**

That is right. The reconciliation skill in Anthropic's finance plugin says the totals should match if posting is real-time. Its process for reconciling the general ledger (GL) to a subledger has four steps:

1. Pull the GL balance for the control account as of period end.
2. Pull the subledger trial balance or detail report as of that same date.
3. Compare the two totals.
4. Investigate whatever differences remain, such as the timing of posting, manual entries that are not reflected, or interface errors.